**Q: My teammate says to set Claude's thinking budget as high as possible because more is always better. We're on Claude Opus 4.5. What number should we really start with?**

Bigger is not free. With extended thinking, the legacy Claude API mode configured through `budget_tokens`, a larger budget permits more reasoning, but the returns diminish and latency rises. Match the starting value to the work: around 1,024 tokens for short tasks, and 16,000 or more for complex ones. Then move the number up or down according to the results you get. The response field `usage.output_tokens_details.thinking_tokens` tells you how much of the budget Claude Opus 4.5 used, and the budget must stay below `max_tokens`.